**Q: Hi! I've already bumped up the retry count and delay on my Zoom meeting-stream bot, and it still keeps reconnecting and eventually gives up. Is there anything to look at besides those config values?**

There are two more things. For frequent reconnections, the RTMS Bot guide in the partner-built Zoom plugin recommends monitoring your server resources, specifically CPU, memory and network. It also says to check for rate limiting, which it ties to making too many connection attempts.

These checks sit alongside the two configuration changes that the guide suggests for an RTMS (Real-Time Media Streams) bot with this symptom: raising `reconnect_max_attempts` (for example, 5 instead of 3) and raising `reconnect_base_delay_ms` when the network is slow.